**Am I right that AI access should depend on someone's role, not be the same for every employee?**

That matches what Anthropic's Enterprise AI Transformation Guide describes. In its AI governance framework, access controls are the component that determines who can use AI systems and what data they can access. The guide says that they work through role-based permissions, and that those permissions should align with two things: a person's job responsibilities and the sensitivity level of the information involved. Access controls are one of four critical components of governance named in the guide. The other three are usage guidelines, quality standards and compliance protocols.